The advisor tool on the Claude Platform, announced in beta on April 9, 2026, bills each model at its own rates. Tokens from the advisor, the model that gives guidance, are charged at the advisor model's rates, and tokens from the executor, the model that runs the task, at the executor model's rates. Anthropic says overall cost stays well below running the advisor model end-to-end, because the advisor generates only a short plan, typically 400-700 text tokens, while the executor handles the full output at its lower rate.